An item's `model_lifecycle` attribute, in the Anthropic Terraform provider's `anthropic_models` data source, gives the model's current lifecycle stage as one of three strings. `active` means the model is available for use, open to new adopters and not scheduled for retirement. `deprecated` means organizations with existing access can still call it, but it is headed for retirement and closed to new adopters. `retired` means it is no longer available and inference requests that name it fail; such a model remains in the catalogue as the historical record of its retirement.